# Decision guide: will the MCP Registry remove this server?

Use these questions to predict how the official MCP Registry (`registry.modelcontextprotocol.io`, in preview) treats a Model Context Protocol server under its moderation policy.

**Is there illegal content in it?** If so, it is subject to removal. The category covers obscene content, copyright violations, and hacking tools.

**Is there malware in it?** Removal applies, and the author's intentions make no difference to the outcome.

**Does it function?** A non-functioning server is removed. One that runs but is buggy or of low quality stays listed.

**Does it have a security vulnerability?** That alone is not grounds for removal. The registry prefers to remain open and pushes this kind of moderation to subregistries, the downstream registries such as the GitHub MCP Registry.

**Does it overlap with another server?** Doing the same job as an existing server is allowed. The exception is one server submitted several times under different names, which is treated as spam and removed.

**Does it provide or contain adult content?** Adult content stays. Obscene content does not, because it falls under illegal content.

| Kept | Removed |
|---|---|
| Buggy or low-quality server | Non-functioning server |
| Server with a vulnerability | Server containing malware |
| Server with the same purpose as another | Same server resubmitted under new names |
| Adult content | Obscene content |

The right-hand column describes what qualifies for removal. The registry makes no guarantees about moderation, so a qualifying server may still be listed.